An engineering lead named Kwame notices that one teammate's experiments with the Claude API are eating most of the balance that his company's Team plan supplies each month. So far his fix has been a shared spreadsheet where people log what they spend.

The pooled monthly API credit on a Team plan is a single shared balance. Everyone with an API key in the linked Claude Console organization can draw from it. To limit usage by project or by teammate, Kwame should set workspace spend limits in the Claude Console. This is worth doing early, because the pool is capped at $500 a month, and if the organization has no purchased credits or auto-reload and isn't invoiced through Anthropic sales, API requests stop once the credits run out until the next monthly credits arrive.